**Troubleshooting: my input token total doesn't match the task budget**

*Applies to:* Claude API task budgets (beta header `task-budgets-2026-03-13`) on supported models such as `claude-opus-5-6`. A task budget, set as `task_budget` in `output_config`, is a token allowance for an agentic loop that the model sees as a countdown.

**Symptom.** You add up the input tokens sent across a tool-use loop and treat the sum as budget spent, but the figure disagrees with a tally of what Claude generated and read.

**Cause.** Payload size and budget spend are separate quantities. The budget tracks what Claude sees (thinking, tool calls, tool results, text), and it ignores how large your request bodies are.

**Illustration.** Take a loop with `task_budget: {type: "tokens", total: 100000}` and one `bash` tool.

| Request | Input sent | Charged to budget | Left |
| --- | --- | --- | --- |
| 1 | about 20 | 5,000 (thinking and tool call) | about 95,000 |
| 2 | about 7,800 | 6,800 (2,800 tool result, 4,000 thinking and tool call) | about 88,200 |
| 3 | about 13,000 | 7,200 (1,200 tool result, 6,000 final report) | about 81,000 |

The input column sums to roughly 20,820 and the charged column to 19,000. Repetition inflates the first number: the user's opening message is in all three payloads and the first assistant message is in two, while the budget takes each of them a single time.

**Fix.** When the client sends the full uncompacted history every time, drop `remaining` from `task_budget` and rely on the server's tracking. Reserve `remaining` for cases where your own code has compacted or rewritten the history. Compute it there as `total` minus the usage of the messages removed so far, leaving out retained messages and any summary you added, because the server already counts them.